**My MCP client kept killing long, silent commands when connected to `claude mcp serve`. Has that been addressed?**

Yes, Claude Code 2.1.271 improved `claude mcp serve` for this case. While a tool call is running, it now sends a progress update every 30 seconds. That has two effects. Clients can show that the call is still running, and idle timeouts don't abort a long command that prints nothing. A command that stays quiet for several minutes still produces a progress update at each 30-second interval, so the client keeps hearing about the call while it waits for the result.